**Q: I found an `openshell-policy/` folder in Anthropic's claude-quickstarts self-hosted sandbox demos. Can I start there and skip `openshell/`?**

No. In `managed-agents/self-hosted-sandboxes/`, `openshell-policy/` is an extension of the `openshell/` demo, which runs each Managed Agents session in an NVIDIA OpenShell sandbox. It reuses that demo's per-session script: its `start.sh` runs `openshell/on-work.sh` with a hook set.

```
ON_WORK_HOOK=openshell-policy/dispatcher/hook.sh
```

That hook is what decides the policy each session gets. Since the older script still creates the sandboxes, get `openshell/` working first. All of its OpenShell, Docker and gateway checks continue to apply once you move to the policy demo.